**Q: Manufact plugin for Claude: deploy only, no logs and no way to stop a deployment. Correct?**

No, the Manufact plugin has tools for both. The plugin, which is listed in the Claude marketplace for deploying, monitoring and managing MCP servers and MCP Apps in Manufact, has six tools that concern deployments:

```
deploy
get_deployment
list_deployments
stop_deployment
get_deployment_build_logs
get_deployment_runtime_logs
```

Stopping is covered by `stop_deployment`. Logs are split across two tools, with `get_deployment_build_logs` for build logs and `get_deployment_runtime_logs` for runtime logs. The remaining three are `deploy` itself, `get_deployment` and `list_deployments`.